**Q: An `agent.mcp_tool_use` event arrived with permission `allow`. Am I supposed to execute it? Python, Claude Managed Agents with async tools.**

No. In Anthropic's example client, the only event that makes your process execute code is `agent.custom_tool_use`. For `agent.mcp_tool_use` and `agent.tool_use`, the client does one thing: it sends a `user.tool_confirmation` when `evaluated_permission` is `ask`. With `allow`, it takes no action on them.

Custom calls get stricter treatment. `allow` starts the tool, `ask` goes through approval, `deny` is not run, and any other value stops the handler instead of running the tool:

```python
is_custom = event.type == "agent.custom_tool_use"
if event.evaluated_permission == "ask":
    ...  # confirm, for all three event types
elif event.evaluated_permission == "allow" and is_custom:
    ...  # run the tool
elif is_custom and event.evaluated_permission != "deny":
    raise RuntimeError(f"Not running {event.id}: its permission is {event.evaluated_permission}")
```